To trim costs on a bike-rental chatbot's back-office agent, a developer sends an update with the second-opinion model simply deleted from the configuration. New sessions keep consulting it anyway.

Omission does not remove it. In Claude Managed Agents (beta), once an agent has the `multiagent_20261001` type, any setting that an update leaves out keeps its stored value. That includes `advisor`, the setting for the model the primary thread consults mid-turn. Removing it takes an explicit value in the agent update:

```json
{
  "multiagent": {
    "type": "multiagent_20261001",
    "advisor": { "type": "disabled" }
  }
}
```

The same rule keeps this update short: `subagents` and `workflows` stay as they were without being resent. It applies only to an agent already on this type. An update that changes `multiagent.type` from `coordinator` replaces the whole block.